**Q: First time building an eval with `/claude-api build-eval`. Nothing in our repo runs test cases against the app yet. Must the runner be written from a blank file?**

No. The Claude API skill ships a template at `shared/evals/report/runner-scaffold.mjs`, and it is the starting point when a project has no eval runner to adapt. A runner is the program that sends each input example through your app and grades the output. Copy the scaffold into your repository and fill in three functions: `loadCases`, `runCase` and `gradeCase`. Execute it with `node` or `bun`, whichever is on your PATH. Expect the first run to exit with code 2 until you, the user, run it once with `--approve-harness`. A project that already has a runner should keep that one.